**`/deadlines --report` in the legal-clinic plugin**

`--report` is the default mode of the `/deadlines` skill in the legal-clinic plugin, the plugin for law school clinics in Anthropic's GitHub repository anthropics/claude-for-legal. Running `/deadlines` with no flag selects it. The mode reads the clinic's deadline ledger at `~/.claude/plugins/config/claude-for-legal/legal-clinic/deadlines.yaml` and produces a rollup that spans all cases. The report begins with three counts:

```markdown
# Deadline Report — [today]

**Active deadlines:** [N]
**Overdue:** [N] ⚠️
**Due this week (next 7 days):** [N]
```